**Q: I've been through several prompt revisions already. At what point do I give up and pay for a bigger Claude model?**

Watch whether the score is still moving. Claude Academy's Introduction to Evals course says to keep changing the prompt and rerunning the eval for as long as it does. When the score stops moving while still short of your accuracy floor, the minimum eval score you require before using a model, the model lacks a capability. Only then is it time to upgrade.

Waiting matters because a bigger model raises the price of every request after the switch. Run each setup two or more times before deciding the score has stalled, since a model's answer to the same case can vary between runs.